An agent for a hotel booking desk stops reaching the room-inventory server, and the developer on call jumps at random between firewall rules, certificates and YAML files.

The setup uses MCP tunnels on Claude Platform (research preview), where a request can break at one of three layers. Checking them in this order gives the search a structure:

1. The outbound connection from your side to the tunnel edge.
2. The inner TLS, meaning the encrypted session between Anthropic and the proxy that you run.
3. Routing and IP validation from the proxy toward the upstream MCP server, here the room-inventory service.

For the first layer, read the cloudflared logs. At the second, the proxy logs `tls handshake failed` when Anthropic rejects its certificate. Messages such as `no route for host` or `IP validation failed` belong to the third.